# Flashcards: Anthropic-managed Agent Skills in the Claude API

Agent Skills extend Claude with specialized expertise. Cover each answer, recall it, then check.

**Card 1. Which Python SDK call lists the Skills that Anthropic manages?**
The Skills API call `client.skills.list(source="anthropic")`, where `client` is an SDK client that has already been set up.

**Card 2. Write the loop that prints the result.**

```python
skills = client.skills.list(source="anthropic")

for skill in skills.data:
    print(f"{skill.id}: {skill.display_name}")
```

The Skills are in `skills.data`, and the two fields printed are `id` and `display_name`.

**Card 3. Which identifiers does that loop show?**
It shows `pptx`, `xlsx`, `docx` and `pdf`.

**Card 4. Which two pre-built Skills both create and edit?**
The PowerPoint Skill (`pptx`) does so for presentations, and the Word Skill (`docx`) does so for documents.

**Card 5. A user wants a spreadsheet analyzed. Which Skill fits?**
The Excel Skill, `xlsx`, which creates and analyzes spreadsheets.

**Card 6. What is the `pdf` Skill for?**
It generates PDF documents.

**Card 7. What happens at the first level of progressive disclosure?**
Progressive disclosure means that a Skill's content is loaded in levels. At the first level, Claude discovers which Skills exist from their metadata.

**Card 8. At that first level, has Claude read the full instructions of `docx`?**
No. During discovery, the full instructions of a Skill stay unloaded, and Claude has only its name and description.